A ceramics seller takes orders through a Shopify store but has never connected accounting software to Claude. She wants a regular snapshot of how the business is doing and wonders whether it is useless until her books are hooked up.

The tool for this is business-pulse, a skill in Anthropic's Small Business plugin, published in the anthropics/knowledge-work-plugins repository on GitHub. Its "More sources" reference adds two data sources to the snapshot, which it calls the pulse: Shopify and the accounting ledger. The pulse still builds from whatever is connected and degrades gracefully, so a missing ledger does not block it.

To install the plugin in Claude Code:

```bash
claude plugin marketplace add anthropics/knowledge-work-plugins
claude plugin install small-business@knowledge-work-plugins
```

In Cowork, it installs from claude.com/plugins.